**`/login` sessions on the Claude apps gateway: default model**

Signing in to a Claude apps gateway through `/login` starts a Claude Code developer on Opus, matching Claude Enterprise plans. The version depends on Claude Code. From v2.1.352, the default is the newest Opus the gateway offers, and the `sonnet` alias uses the newest Sonnet. Before v2.1.352, the starting model is Opus 4.7. Administrators should confirm, ahead of developer updates, that gateway policies and the provider account allow the newest Opus and Sonnet on offer, or else pin other versions. Skipping that check can cause requests to fail.